Two queries to Claude Platform's beta Usage and Cost Analytics API can cover different periods even when given identical times. Suppose both start at 09:30 UTC: the query with daily (`1d`) buckets moves back to UTC midnight, while the query without a bucket width moves back to 09:00. The cause is range rounding, which takes each end down to a UTC bucket boundary, or to the hour without buckets. For a fair comparison, choose `starting_at` and `ending_at` values that stay put in both queries, here UTC midnight.